**Naming rules for a query builder that targets the Claude usage report**

A helper that assembles URLs for `/v1/organizations/usage_report/messages` has to spell parameter names exactly. The endpoint is part of the legacy Usage and Cost API, serves Claude Console organizations and requires Admin API credentials. (New integrations belong on the Usage and Cost Analytics API, in beta.)

**Rule 1: filter names cannot be generated by adding an "s".** A filter restricts the report to matching usage. The model filter is `models[]`, as in `models[]=claude-opus-5-6`, and the service tier filter is `service_tiers[]`, as in `service_tiers[]=batch`. The context window filter stays singular: `context_window[]=0-200k`. Hard-code these names.

**Rule 2: the filter and the grouping value for one dimension differ.** Grouping splits results by a dimension through `group_by[]`, which takes values such as `model`, `inference_geo` and `speed`. The matching filters are `models[]`, `inference_geos[]` and `speeds[]`.

**Rule 3: two filters have fixed vocabularies.** Validate `speeds[]` against `standard` and `fast`. Validate `inference_geos[]`, the data residency filter, against `global`, `us` and `not_available`. The last value marks models released before February 2026, which don't support the `inference_geo` request parameter.

**Rule 4: treat `group_by[]` as a list.** It may repeat, as in `group_by[]=speed&group_by[]=model`. Anything that can be filtered can also be grouped: API key, workspace, model, service tier, context window, data residency or speed.

**Rule 5: allow filters and groupings together.** A good unit test expects this fragment, which keeps only `us` usage and splits each day by model:

```text
inference_geos[]=us&group_by[]=model&bucket_width=1d
```